Minor versions of the Anthropic TypeScript SDK (`@anthropic-ai/sdk`) can include certain backward-incompatible changes, even though the package generally follows SemVer (semantic versioning) conventions. Three kinds are allowed:

1. Changes limited to static types, with runtime behavior left unbroken.
2. Changes to library internals that are technically public but neither intended nor documented for outside use.
3. Changes not expected to affect the vast majority of users in practice.